**Exact criteria for a "skipped" tool call in Resumable Messages?**

Two conditions, and both must hold. First, the tool call has no result. Second, it comes before a `fallback` block within the same `assistant` message. The `fallback` block appears when Claude refuses a turn and another model takes it over, in a request that enables Resumable Messages (Claude API beta, header `resumption-2026-10-08`). The API skips each call that meets both conditions.

Skipping doesn't mean deletion on your side. If the call's block is complete, send it back in `messages` exactly as you received it. Your application just doesn't run it. A call that already has a result fails the first condition, and a call placed after the `fallback` block fails the second, so this skipping rule covers neither.